**Old projects don't show up in Claude**

A graduate student named Tomás signs in to claude.ai on his new laptop and looks for the thesis analyses he ran last term on his lab's shared server. The project list has none of them, and he starts to worry that they were deleted.

Their absence from the list is expected. Tomás made them in the standalone Claude Science desktop app, which has closed now that Claude Science (in beta) has moved into Claude. Projects from that app stay on the computer or server where the app was used, which in his case is the lab server and not the laptop. They appear in Claude only after the user adds them. To see his thesis projects in Claude, Tomás adds them at claude.ai/move-claude-science.